A corporate finance manager has inherited a half-empty workbook with tabs for income, balance sheet and cash flow, and wants it completed without the work starting in the wrong place. The 3-statement-model skill, part of the model-builder plugin in Anthropic's anthropics/financial-services GitHub repository, sets an order for Claude to follow. Step 1 is to analyze the template's structure before entering any data, so that Claude understands its architecture first. Step 2 covers filling in data without breaking formulas. Step 3 validates the formulas before anyone relies on their outputs. Step 4 runs quality checks sheet by sheet, across the Income Statement, Balance Sheet, Cash Flow Statement and supporting schedules. The skill's stated aim for this guidance is to complete any 3-statement template while preserving existing formulas and keeping the data intact.